Inheritance supplies a Claude Enterprise member's effective spend limit whenever no per-user override is set. The Spend Limits API reports the level in the `source` field: `rbac_group` for the member's group (when the organization uses group-based limits), `seat_tier` for the seat tier, or `organization` for the organization-wide default. A limit inherited from a group is a per-member default, so each member is gated on their own spend and no budget is pooled across the group.